A chat interface built on Claude Managed Agents should not print `high_risk` or `indeterminate` to the people using it. Those strings exist for the client program, which can choose a code path from them and save them in audit records. The program also needs a fallback path, since it should tolerate values it has never seen, both here and in `evaluation.type`. The strings come from the `reason_code` field of an `auto` evaluation.